A greeting-card startup's parser crashes with a missing `input` field. It assumed everything in Claude's reply was a desktop action, yet the first item turned out to be a sentence.

Responses from the computer use tool (`computer_toolset_20260801`) on the Claude API can combine commentary with actions. Partway through fetching an image, after seeing a screenshot, `claude-opus-5-6` might return this `content`:

```json
[
  {"type": "text", "text": "I'll open the web browser to find a picture of a cat."},
  {"type": "tool_use", "id": "toolu_01WkoTUvSHDzTBu2xnGk8Ep8", "name": "left_click",
   "toolset_name": "computer", "input": {"coordinate": [512, 742]}},
  {"type": "tool_use", "id": "toolu_017nJn3RgSCkTMwuZDb4uUov", "name": "screenshot",
   "toolset_name": "computer", "input": {}}
]
```

The parser should check each block's `type` and execute only the `tool_use` blocks, in order. Each one names a member tool and carries `"toolset_name": "computer"`. The empty `input` on `screenshot` is normal, and both calls need a `tool_result`.